**Is it safe to label every `null` in the `group` object as "unknown" on my Claude usage dashboard?**

That label would blur three different situations. In the Usage and Cost Analytics API (beta), `group` lists all dimensions on every row, and a `null` there can mean:

1. You didn't include the dimension in `group_by[]`, so the row isn't broken down by it.
2. You grouped by it, but this row has no value. Code execution usage, for example, has a `null` `model`.
3. The dimension doesn't apply to your type of organization. `api_key_id` is only for Claude Console organizations and `slack_channel_id` only for Claude Enterprise organizations, and elsewhere they are `null` on all rows.

Check your request and your organization type first to see which case you have.